A school district's timetable software has no API, so a developer built an agent that has Claude Fable 5 work the program's screens. After the model name changed to `claude-fable-5-2` on the Claude API, the first request came back with a 400 error.

The cause is the tool declaration. The agent relies on computer use, declared as a `tools` entry of type `computer_20251124`. Claude Fable 5 accepts that type with its beta header. Claude Fable 5.2 returns a 400 error for it on every platform except Amazon Bedrock.

Two changes fix the agent. First, declare the `computer_toolset_20260801` toolset in place of `computer_20251124`. Second, update the agent loop, the code that carries out the model's actions and returns results, so that it works with the toolset. Swapping the type string is only the first half.